A Claude API response may carry a property that the Anthropic Ruby SDK has no definition for. That value is still readable, provided you pick the right syntax. Destructuring with a pattern such as `obj => {prop: prop}` is meant for the fields the SDK knows. To get at any field, known or unknown, index the object with a symbol, as in `obj[:prop]`.

```ruby
anthropic = Anthropic::Client.new
reply = anthropic.messages.create(
  max_tokens: 1024,
  messages: [{role: "user", content: "Suggest a book title."}],
  model: :"claude-opus-5-6"
)

puts(reply[:my_undocumented_property])
```